# Design note: controlling what Claude Tag can reach in Linear

An admin connecting Claude Tag to Linear makes several access decisions, and they are made in different places and at different times.

**Identity.** Claude connects with its own credential rather than a person's. That credential is a Linear personal API key, and it should come from a Linear seat set aside for Claude. Creating it from the admin's own account is the thing to avoid. With a dedicated seat, Linear's audit log shows Claude's activity under that seat.

**Write access inside Linear.** Linear itself is the only place where the projects Claude can write to can be limited. Claude Tag has no setting for this. The key should therefore be scoped to specific Linear teams at the time it is created.

**Reach across workspaces and channels.** This decision belongs to Claude Tag, and it has to come before saving. The first credential added for a service from the **Claude's connectors** tab is on in every workspace and channel as soon as it is saved. An admin who wants Linear available more narrowly should look into where a new connector applies before clicking **Connect**.

**Handling of the key.** The Agent Proxy is the component that injects the credential. It does so at the network boundary, outside the sandbox.

| Question | Where it is settled |
| :- | :- |
| Whose name is in the audit log? | The Linear seat that creates the key |
| Which projects can Claude write to? | The key's team scope in Linear |
| Which channels have the connector? | Claude Tag, considered before saving |